Some IP work happens while a lawyer is actively on a matter, and some deadlines approach while nobody is looking. Anthropic's claude-for-legal IP Counsel Plugin (`ip-legal`) uses commands, run on the user's invocation, for the first kind and scheduled agents for the second. A ranked report of renewals, affidavits and maintenance falling due within 90 days, computed from the portfolio register and posted at a default weekly cadence, comes from the agent named ip-renewal-watcher.